"Only people invited" is the setting that makes a classic Claude project private on Team and Enterprise plans. With it selected, the project's creator is the only user with access by default. All content in the project, meaning its chats, project knowledge and artifacts, remains inaccessible to other members of the organization unless they are explicitly invited. Inviting people relies on project sharing being enabled, which admins can turn off.